**Creating an EFS end customer profile in Python: one call or two?**

One call creates the user profile and marks it as eligible. For Enterprise Frontier Safeguards (EFS, beta) on Claude Models on Google Cloud (Google managed), each end customer of your platform gets their own profile. Pass the ID of Anthropic's eligibility list that you matched them against (`elst_` prefix) and your default workspace's ID. With the Python SDK:

```python
import anthropic

workspace_id = "wrkspc_01JwQvzr7rXLA5AGx3HKfFUJ"

client = anthropic.Anthropic()

profile = client.beta.user_profiles.create(
    name="Example Co",
    policy_attestations={
        "efs_edc_20261119": {
            "type": "list",
            "eligibility_list_id": "elst_011CZkZEw1jJdr7oATSiWoB2",
        },
    },
    workspace_id=workspace_id,
    betas=["platform-efs-attestation-2026-11-05"],
)

print(profile.id)
```

The method lives under `client.beta` and takes the `platform-efs-attestation-2026-11-05` beta. Store the printed ID, which starts with `uprof_`. If the end customer already has a user profile, mark that one as eligible instead of creating another.